**Subagent teams under Claude Opus 5**

Multiagent coordination is among the improvements in Claude Opus 5 compared with Claude Opus 4.8. The model directs teams of subagents, which are agents it delegates work to, and does so well. Writer-verifier patterns, in which one agent produces work and another checks it, are effective, and cases of agents overwriting each other's work are few. Cost-sensitive workloads should cap delegation to subagents.